Tomasz administers cloud accounts for a regional retail chain. A development team asks him to approve an AI model for a new internal tool, and his first question is practical: will he have to set up separate logins, separate invoices and a separate set of controls?

With Claude in Microsoft Foundry, hosted on Azure, his teams keep what they have. Anthropic's changelog says that customers use Claude with the Azure authentication, billing, and governance controls their teams already use. Authentication covers how people and applications prove who they are, billing covers how usage is charged, and governance covers the rules an organization sets over its cloud resources.

Since the chain already runs on Azure, Tomasz can point the team to the Azure-hosted option in Microsoft Foundry and manage its use of Claude through those existing controls.